**Q: I build Power BI reports all day and use Claude on the side. Is there anything in the Claude marketplace made for Power BI work specifically?**

Yes. Power BI Skills - Automations.app is a plugin listed in the Claude marketplace, at claude.com/marketplace/plugins/power-bi-skills-automations-app. It provides Agent Skills, each one aimed at a particular kind of Power BI task. Its listing describes the scope as "Agent Skills for Power BI semantic models, DAX, Power Query, refresh, security, report design, performance, governance, and marketing analytics." That is nine subject areas, running from the model and its formulas through data refresh and report speed to marketing reporting. The listing page has an "Add to Claude" link for adding the plugin.